**Why the Claude API asks for a string where an object was sent**

A validation message that demands a string can surprise a developer who deliberately wrapped a fallback credit token in an object. The cause is a missing beta: the object form is accepted only with `fallback-credit-2026-07-01`. A retry that lacks it fails with a 400 error:

```text
fallback_credit_token: Input should be a valid string
```

Two changes clear it. One is sending the `fallback-credit-2026-07-01` beta and keeping the object. The other is putting the token in `fallback_credit_token` as a string.